Marta, a freelance bookkeeper, likes a tidy screen on her MacBook. At the start of each day she quits every app she isn't looking at, Claude Desktop included. Later, deep in a spreadsheet, she double-taps the Option key to ask Claude about a formula, and nothing appears.

The shortcut she is pressing belongs to quick entry, the feature of Claude Desktop on Mac (macOS 12 or later) that opens a text box for Claude from any app. Quick entry works only while Claude Desktop is running, and she had quit it. The fix costs her no screen space: she opens Claude Desktop and leaves it running in the background. The Claude window doesn't have to be visible. With the app running out of sight, a double-tap on Option brings up the text box over her spreadsheet.